**Reading a `404` or `400` after choosing an environment for Claude Tag**

A `404` can come back when a Slack channel or workspace is pointed at an environment (`env_`) or self-hosted runner pool (`ccpool_`) that the organization doesn't have. A `400` is the result when the environment has been archived, because only an active environment is accepted. Restricted pools are handled under rules of their own. These responses come from writing the `environment_id` setting in the Claude Tag API (beta, Claude Enterprise organizations only).